A customer service lead at a bicycle shop, Amina, was reading through a complaint about a delayed frame order on a thread her team shares. She wanted to leave a note for the mechanic about the warranty, right beside the email itself.

The Spark plugin in the Claude marketplace includes a feature its listing calls collaborating in context: Claude can post team chat comments on shared threads. Amina can ask Claude to read the customer's thread and then add a comment telling the mechanic to check the warranty terms. The note appears as a team chat comment on that shared thread in Spark. Among the plugin's tools, one is named `comment`.